**`status: "running"` in async tools (Claude Messages API)**

`running` is the only `tool_result` status that makes a tool call async, which means that the call stays open and accepts late results: further `tool_result` blocks sent afterward for the same call. The other two values, `completed` and `failed`, end the call. If the first result has no `status`, it is final regardless of the words in `content`, and no late result can follow. Async tools need no beta header of their own.

```json
{ "type": "tool_result", "tool_use_id": "toolu_01", "status": "running", "content": "The tests are still running. Job ID: job_42." }
```